An aquarium-supplies retailer has published its public keys and given the signing key to its agent server. What's missing is the configuration that tells the server who it signs as and which addresses may be sent a token.

That goes in the `agent_identity` section of the self-hosted Claude Managed Agents settings file:

```yaml
agent_identity:
  issuer: https://agents.example.com
  key_file: /run/cma-server/agent-identity/signing-key.pem
  direct:
    audiences:
      - audience: https://mcp-gateway.example.com
        urls:
          - https://mcp-gateway.example.com
```

`issuer` is the URL where the public keys are published, and `key_file` points to the signing key. Each item under `direct.audiences` covers one receiver, the MCP server or gateway that checks tokens. Its `audience` names that receiver as an `https://` URL, and its `urls` list holds the URL prefixes of the MCP servers that can receive a token for it.

The retailer also has to list the receiver's hostname, `mcp-gateway.example.com` here, in `mcp.allowed_hostnames`.